Hana joined a platform team last week and inherited a Terraform project that registers the company's storage bucket with Anthropic. Reading through the state, she wants to know where the bucket's current condition is reported and whether it is something she is meant to set herself.

The Anthropic Terraform provider reports it in the `status` attribute of `anthropic_beta_external_storage`, the resource for a bucket in the organization's own cloud account. `status` is read-only, so Hana reads it and never writes it in configuration. It has four nested blocks: `active`, `available`, `draining` and `pending_configuration`.

Three of them, `active`, `available` and `draining`, carry `healthy` and `last_checked_at`, which describe the bucket's latest recorded check. `draining` also has `removal_started`, which is true once a delete has begun removing the storage. No attributes are listed for `pending_configuration`.